A quiet night still produces a legitimate note: the suggested line is "nothing material overnight, maintaining positioning". Timing matters too, since a view written at 6am reflects pre-market conditions that may change by the open, so takes should carry a time stamp and say so. Both instructions to Claude come from the morning-note skill, part of the earnings-reviewer plugin in Anthropic's anthropics/financial-services GitHub repository.